A robotics startup runs a housekeeping bot that removes finished Claude projects. Most go away quietly, but one fails with a message that it "has sessions attached to it that this API cannot delete". The developer wants to know what to look for inside that project.

The Claude Compliance API returns this 409, typed `invalid_request_error`, when `DELETE /v1/compliance/apps/projects/{project_id}` is called on a project in the new projects experience. Any of three conditions can cause it:

- The project holds a session that this endpoint cannot delete, such as a thread connected to the owner's computer or a thread session that another user owns or started.
- A chat is connected to the owner's computer.
- The project has more than 5,000 sessions.

Classic projects (`is_coordinated` is `false`) have a different 409, which is about chats still attached.